Direct application to Anthropic is the Enterprise Frontier Safeguards (EFS) path that a platform follows when Anthropic has told it that its customers apply directly. On this path the platform doesn't receive Anthropic's eligibility list, and it doesn't mark customers as eligible. Each customer must hold their own bucket and their own key, and each customer reviews their own Safety Cases.